A `POST` arriving with `User-Agent: anthropic-dlp/1` carries one of three headers that Anthropic always attaches when asking a server for an allow or deny verdict; the other two are `Content-Type: application/json` and `Accept-Encoding: identity`. Custom headers set by the administrator may accompany them, and `webhook-*` signature headers join after the organization has a signing secret. Together these make up the headers of an Inference hooks request, a feature limited to Claude Enterprise organizations.